**What JSON body do I send when redacting a memory version on the Claude API? I can't work out what to put after `-d`.**

Leave `-d` out, because the request has no body. The beta Redact a Memory Version call is a POST whose URL carries both inputs: the memory store ID (`memstore_...`) and the memory version ID (`memver_...`). The example request declares the empty body with `Content-Length: 0`:

```bash
curl https://api.anthropic.com/v1/memory_stores/$MEMORY_STORE_ID/memory_versions/$MEMORY_VERSION_ID/redact \
    -X POST \
    -H 'Content-Length: 0' \
    -H 'anthropic-version: 2026-10-21' \
    -H 'anthropic-beta: agent-memory-2026-07-22' \
    -H "Authorization: Bearer $ANTHROPIC_API_KEY"
```

Your Anthropic API key goes in the `Authorization` header as a bearer token. A 200 response contains the memory version, one entry in the memory's history, as a `BetaManagedAgentsMemoryVersion` object.